Linkly is a plugin listed in the Claude marketplace for working with links. Its listing names three jobs: creating branded short links, tracking click analytics on links, and keeping the links in a user's docs healthy. The plugin is powered by the official Linkly MCP connector. It ships with a skill called link-hygiene and a command called `/shorten`.